New Sealed Safety Data starts going to Anthropic-managed storage once a workspace's detach from its customer-owned bucket takes effect, unless that workspace goes back to Legacy ZDR (Zero Data Retention). The same update also ends the workspace's use of the Enterprise Frontier Safeguards (EFS) beta. In the Admin API, both effects follow from giving the workspace field `safeguards_storage` the value `{"type": "internal"}`.